**Splitting one oversized function into three**

A backend developer at a logistics startup has one long function that runs before her agent's tool calls. It checks authorization, validates input and writes a log, and it has become hard to change.

The Claude Agent SDK lets her register several independent hooks (callbacks run on agent events) on one event by listing several matcher entries. For `PreToolUse`, the event before a tool call, Python looks like this:

```python
options = ClaudeAgentOptions(
    hooks={
        "PreToolUse": [
            HookMatcher(hooks=[authorization_check]),
            HookMatcher(hooks=[input_validator]),
            HookMatcher(hooks=[audit_logger]),
        ]
    }
)
```

And TypeScript:

```typescript
const options = {
  hooks: {
    PreToolUse: [
      { hooks: [authorizationCheck] },
      { hooks: [inputValidator] },
      { hooks: [auditLogger] }
    ]
  }
};
```

The names stand for callbacks she defines herself. No entry sets a matcher, so none filters by tool name. The three run in parallel and may finish in any order, so they must not depend on each other, and the most restrictive permission decision applies.